# Troubleshooting: project files appear in Documents (Claude Desktop on 3P)

**Applies to:** Claude Desktop on third-party (3P), version 20.24353.0 or later.

**Symptom.** Users find their project files in the Documents folder instead of `~/Claude/Projects`, which is the default location for project files. A personal iCloud or OneDrive account can sync Documents.

**Likely cause.** The `allowedWorkspaceFolders` configuration key lists `~/Documents/Claude` and nothing else. In that case, these versions keep project files in Documents.

**Fix.** Add `~/Claude/Projects` to the list. The Restricted and Locked down security profiles, which are example sets of configuration keys for administrators, already allow both paths:

```
[{"path":"~/Documents/Claude"},{"path":"~/Claude/Projects"}]
```

**If files still land in Documents afterward,** check for two expected cases:

- The project had files in Documents already. Such a project keeps using that folder.
- The user's **Storage folder** is set to `~/Documents/Claude`. New projects for that user also use Documents.

**A related check while the configuration is open.** Restricted and Locked down both contain the key `allowedEgressHosts`, set to `["*.example.corp"]` in Restricted and to the empty list `[]` in Locked down. The correct name for this key depends on your deployment:

| Situation | Name to write |
| - | - |
| On a Claude apps gateway | `coworkEgressAllowedHosts` |
| Before Claude Desktop 19.28495.0 | `coworkEgressAllowedHosts` |
| Otherwise | `allowedEgressHosts` |

Keep the two version numbers apart. Version 19.28495.0 concerns the name of the egress key, while 20.24353.0 is the first version with the project-file behavior described in this entry.